**When latency changes reach the codebase**

The changes of a winning Claude API configuration are applied after the measuring is over, singly: either one uncommitted edit after another or a separate patch file for each. Until then, while models, effort levels, thinking settings and other changes are still being compared on the eval, every trial setting lives in one of two places, the test runner or behind a flag. This is how a measured latency-optimization search handles its experimental settings.